# Questions gateway operators ask about Claude Code requests

**We named a model with our own alias. How large a context window does Claude Code assume?**
For any model ID it doesn't recognize, Claude Code has defaulted to 1M tokens since v2.1.323. The real window for a gateway or custom model ID can be declared with a client-side setting, regardless of how the developer connects.

**Can the alias have the capabilities of the model it stands for?**
Yes. Add a `modelOverrides` entry to the settings you hand out, mapping the underlying model's Anthropic ID to your alias. It works for all connection methods: the Amazon Bedrock or Agent Platform format, the Anthropic Messages format, and Claude apps gateway sign-in.

**Which header contains the developer's credential?**
A gateway credential can be in `Authorization`, `x-api-key`, or both, according to the credential variable that was set. With company sign-in, `Authorization` contains that sign-in's token. A developer who has only a claude.ai login, with neither a gateway credential nor company sign-in, sends the login's token in `Authorization`.

**What value does `anthropic-version` have?**
It carries the API version, which is currently `2023-06-01`.

**Is the `anthropic_version` body field the same thing?**
No. Requests in the Amazon Bedrock format and in the format of Google Cloud's Agent Platform (formerly Vertex AI) include that body field as well, and its value is the provider dialect string. It does not repeat the header's value, so a gateway shouldn't treat the two as interchangeable.